Suppose Claude Code reports `Response stalled while thinking` or `Connection closed while thinking`, or you wake a laptop to find `Connection lost while your computer was asleep`. You might instead see `The model's tool call could not be parsed (retry also failed).` or `Connection lost before a response was produced`. In the Claude Code error reference, the place to look up any of these messages is the topic on automatic retries.